**Does adding `metadata` change which credential I need?**

*I've been creating Claude Managed Agents sessions with an API key. Now I want to add file references in `metadata` for my self-hosted sandboxes. I heard that requires an access token from Workload Identity Federation. True?*

No, your API key still works. An access token from Workload Identity Federation, obtained by exchanging a workload's identity token, is one credential that the Claude API accepts. It accepts others as well, including an API key, for requests like creating a Managed Agents (beta) session with an S3 path or commit SHA in `metadata`.

Use that key in the code that creates sessions, and don't forward it into the sandbox. A per-session sandbox should receive the work item's `secret`, which Anthropic issues for that session, and never your API key or environment key.